Between meetings, a hedge fund analyst named Kenji types a quick request to refresh his written case for shorting a retailer. He names the company but says nothing about what has happened. What should come back?

Under the thesis-tracker skill, in the equity-research plugin of Anthropic's anthropics/financial-services repository, the answer is a question. The first workflow step, "Define or Load Thesis", separates two cases. A new investment thesis needs its full set of details, such as position, pillars and risks. For an existing thesis that is being updated, the skill tells Claude to ask the user for the new data point or development.

Kenji supplies the news, for example a competitor move or a management departure. That item then feeds the next step, the update log, which records its date, its impact on the thesis, the action and the updated conviction.